**Interface spec: what a chat screen shows for each Claude Managed Agents event (Python SDK)**

A product built on Claude Managed Agents (beta) renders a session's event stream. This spec covers three states that a model change can bring to the screen.

**Refused.** Decide this on `session.status_idle`, the event emitted when the agent has nothing more to do. Either `stop_details` or `stop_reason` can carry the type `refusal`, so test both:

```python
def turn_was_refused(event) -> bool:
    return any(
        field is not None and field.type == "refusal"
        for field in (event.stop_details, event.stop_reason)
    )
```

Show a "request declined" state when it returns `True`. A `False` is not proof of success, because a refusal that supplies no details can look like a turn that simply ended.

**Working.** The status line displays text from `agent.message` events between tool calls. With some models, for example Claude Opus 5.5, longer text at those points might never reach the client, and an `agent.thinking` event appears in its place. That event has no text, so no rendering code can recover the update. Fix it in the agent's prompt with an instruction such as "Keep each progress update to one short sentence."

**Failed.** Show an error state on `session.error`. If these events begin right after the agent was moved to a new model, have the on-call engineer check the workspace's data retention against that model's requirement. A successful update response doesn't rule this cause out: the update can be accepted without the required retention, and the error surfaces only when a session calls the model.